**The four-phase Claude Design rollout**

The rollout that Anthropic recommends for Claude Design on Team and Enterprise plans has four phases:

1. Design system setup by 2–4 trusted designers and design leads, including product templates, with generated output reviewed for brand consistency before moving on.
2. The full design team, which stress-tests the design system on real projects.
3. Product managers, UX researchers, and adjacent functions.
4. The entire organization or specific departments.

There are no strict limits on how many users can be onboarded at once.